**`drop_block` and other causes of dropped thinking**

`drop_block` is an outcome of the Claude API's history-editing check, and it is one example of how a thinking block gets dropped from a request. Another example is replaying a block to a model that can't read it. Whatever the cause, the API drops the block on that request, and the messages cache, the prompt cache tier for conversation history, changes from that block's position onward. The tools cache and the system cache stay intact. No cache-preserving form exists for this case.